# Choosing between Bedrock Mantle and the standard Amazon Bedrock provider in Claude Desktop on 3P

Claude Desktop on 3P (third-party inference) can reach Claude models on Amazon Bedrock through the standard Amazon Bedrock provider or through Bedrock Mantle, Bedrock's Anthropic-native API surface. How users should authenticate usually settles the choice.

**You want to distribute a token and skip AWS setup on devices.** Bedrock Mantle fits. It authenticates with a bearer token only. Put the token in `inferenceBedrockBearerToken`, a string key available since version 1.2581.0 and shown in the app as **AWS bearer token**. The value is static, and profile or helper-script credentials are the better choice wherever a provider supports them. Mantle supports a helper script through `inferenceCredentialHelper`, an executable that prints the token to stdout at runtime.

**You want each user to sign in to AWS inside the app.** Use the standard provider. `inferenceBedrockSsoStartUrl` (string, since 1.6259.0, **AWS SSO start URL**) turns on in-app AWS sign-in without the AWS CLI. It is set along with `inferenceBedrockSsoRegion`, `inferenceBedrockSsoAccountId` and `inferenceBedrockSsoRoleName`. Mantle ignores every `inferenceBedrockSso*` key.

**You want credentials to come from an AWS named profile.** Mantle is ruled out here as well. The key that names the profile for inference credentials is `inferenceBedrockProfile` (string, since 1.2581.0, **AWS profile name**), and it has no effect when the provider is Mantle.

**You want server-side Web Search.** Switching between the two providers doesn't help, because neither Mantle nor the standard Amazon Bedrock provider supports it.